A marketing operations specialist chains three agents together: one plans a campaign, one edits the website and one publishes. She wonders whether the publishing agent should simply obey whatever the planner hands it.

It should not. Anthropic's Zero Trust for AI Agents guide says multi-agent systems require explicit trust boundaries. Agents should verify the identity and authorization of other agents before accepting delegated tasks, so the publisher confirms who is asking and whether that agent is authorized to ask. Authorization checks belong at each step of the workflow, rather than trusting that the initiating agent had appropriate permissions. Where possible, she should also log all inter-agent communications and flag unusual delegation patterns for review, so that an odd handoff between her agents gets looked at.